"Don't let a tool rewrite our policies" was the shop manager's only condition when a florist's developer proposed an automated cleanup of the order-help bot's prompt on the Claude API.

The `/claude-api prompt-audit` command in Claude Code suits that condition, because its output is a patch to review, not a rewrite. It first reports its findings, then proposes edits as a diff. This hunk comes from Anthropic's support-desk example:

```text
-After any refund or escalation, verify twice before submitting: re-fetch
-the order, re-check every figure in your reply against the fresh lookup,
-and review the reply a second time for errors.
+Before submitting a refund or an escalation, re-fetch the order and confirm
+every figure in your reply matches the fresh lookup.
```

It also lists what it deliberately left alone. In that example, the list held the refund window, the tone requirement and the quality bar.